Ruth, a Windows administrator at a university computing centre, tried to limit which Enterprise Admin Console organizations her lab PCs accept Claude Code settings from. She wrote the list into the HKCU registry, and sign-ins to other organizations still went through.

The setting is `allowedAdminConsoleOrgUUIDs` (Claude Code v2.1.336 or later), and its location decides whether it counts. It has managed scope: Ruth sets it in the MDM policy if the machine has one, and otherwise in a managed settings file.

Claude Code ignores the key in four places:

- HKCU
- server-managed settings
- `policyHelper` output
- any source that also sets `forceLoginOrgUUID`

So she moves the list to the right source and checks that the same source doesn't set `forceLoginOrgUUID`:

```json
{
  "allowedAdminConsoleOrgUUIDs": ["xxxxxxxx-xxxx-xxxx-xxxx-xxxxxxxxxxxx"]
}
```

Once it applies, Claude Code refuses a sign-in to any unlisted Enterprise Admin Console organization.